While drawing an architecture diagram for a recipe app's meal-planning assistant, a backend developer reaches the box labeled "stored Claude prompts and responses" and wants to place it inside the company's cloud account, next to the rest of the system. The offering that matches this picture is Enterprise Frontier Safeguards (EFS). Under EFS, the prompts and responses that are stored stay in a cloud account belonging to the organization itself.

Two notes belong beside that box. First, EFS is a beta offering. Second, its availability comes under the agreement the company has with Anthropic; examples of such terms are the Internal use only terms, the Commercial Terms of Service, and the Service Specific Terms. The developer should identify the company's agreement and read its terms before treating the diagram as final.